**Q: I'm curious how bare-bones the Anthropic C# SDK was at 0.1.0. Could you stream responses or page through lists? And how painful were union types?**

Version 0.1.0 of the Anthropic C# SDK, released on 2025-10-27, covered those basics. It added streaming methods and basic support for paginated endpoints, which return results a page at a time.

For unions, which are values that can be one of several variant types, the release added switch and match helpers plus implicit union casts. Enums gained implicit conversions. Calls also became shorter in one case: 0.1.0 allowed you to leave out the params object, provided that every parameter was optional.